Weeks of testing have left Dmitri, who builds internal tools for a logistics company, unsure which MCP servers his machine still holds logins for. One of those logins belongs to an old test account, and he wants a fresh sign-in.

Two MCP Inspector CLI flags cover this. `--list-stored-auth` shows what is on disk: it prints `{ oauthStatePath, storedServerUrls }` and exits without connecting. `--relogin` revokes the grant at the authorization server, discards the stored OAuth for the server URL before connecting, and starts over.

```bash
mcp-inspector --cli --list-stored-auth

mcp-inspector --cli --transport http --server-url https://api.example/mcp \
  --relogin --method tools/list
```

`--relogin` works for HTTP/SSE only, and adding `--no-revoke` skips the revocation. The new interactive login requires a TTY on stdin or stderr, or `MCP_AUTO_OPEN_ENABLED=true`.